"Teach" is a pedagogy posture, a setting for how much a skill does versus the student, in the legal-clinic plugin (anthropics/claude-for-legal). Under teach, the skill does not produce work product. Students write the draft, and the skill gives Socratic feedback and only shows models after two attempts. The `build-guide` skill, which supervising attorneys use to choose among guide, assist and teach, describes it as "Slowest, most pedagogical" and good for seminar-style clinics or when learning is the primary goal.